**Parsing the timestamp of a Plugin version**

A string such as `2026-03-14T09:26:53.589793Z` in a Plugin upload response follows RFC 3339, so a client should read it with an RFC 3339 date-time parser. It arrives when a Claude Enterprise organization adds a version through Create Plugin Version in the Claude API's Plugins API, an API that Claude Console organizations and organizations with HIPAA readiness enabled cannot use. Within the returned PluginVersion object, which describes the stored version, this timestamp is the value of `created_at`.